**An interrupted Claude Code install**

Closing the terminal while Claude Code is installing on macOS, Linux or WSL interrupts the `claude install` step, and other interruptions have the same effect. Recovery consists of running the install command once more. You can recognize this case by the number that the install script prints after `Installation was killed before it could finish`: an interruption shows up as exit code 129, 130 or 143.